Anthropic's logging recommendation for Claude on Amazon Bedrock sets a floor: log your activity on at least a 30-day rolling basis. A rolling basis means the window moves forward with time, so the log always covers the most recent 30 days or more. The recommendation has two stated purposes, which are understanding your activity and investigating any potential misuse. Bedrock's invocation logging service can supply the record, since it logs prompts and completions.